**Q: Long chat, context filling up. Which kind of compaction can I use once async tools are involved in a Claude Messages API conversation?**

Use compaction at a token threshold. That is the `compact_20260112` edit, which is separate from the `compaction` parameter, and it is supported with async tools.

Compaction on demand is not available. If `messages` holds a running result (sent while an async call is still in progress) or a late result (delivered afterward, at the end of the conversation), a request that sets `compaction` returns a 400 error. Waiting for the calls to end won't change that: the 400 still comes back after every call has finished.

With the threshold edit, keep the messages before a `compaction` block if a call was still running at that block.